**Q: What shape does each item in the conversation list take when I call Claude on Vertex AI from Python? Can I just use strings?**

Each item in the `messages` list that you pass to `client.messages.create` in the Anthropic Python SDK is a dictionary, with the text placed inside it. The dictionary has a `role`, which is either `"user"` or `"assistant"`, and a `content`, which is the actual text:

```python
messages=[
    {
        "role": "user",
        "content": "What is quantum computing? Answer in one sentence"
    }
]
```

Choose `"user"` for content written by a human that you want to feed into Claude. The `"assistant"` role marks content that Claude generated and sent back to you.